Pressing stop after the agent has gone quiet usually changes nothing in Claude Managed Agents (beta), because an `idle` session has no running turn to halt. Self-hosted environments supply the exception: where a worker claimed a work item and failed it, the idle session responds to the stop event by putting the work back in the queue for the next worker claim. The event in both situations is `user.interrupt`.